**Decision guide: scopes for plugins, connectors and Claude Tag**

Plugins, connectors and Claude Tag each have their own pair of scopes on an Enterprise Admin API key, where a scope is a permission that the key holds. Start from the job the key must do.

**You need to inspect plugins.** Choose `read:plugins`, a Plugins API scope that reads plugins and their settings and downloads plugin files.

**You need to publish or retire plugins.** Choose `write:plugins`. It uploads plugins and versions, picks the version that members are served, changes installation settings and deletes plugins, including members' personal ones.

**You need to inspect connectors.** The Connectors API is in beta. Its `read:connectors` scope reads the organization's connectors, what each custom role allows on them, members' connector requests, and blocks.

**You need to act on connector requests.** Choose `write:connector_requests`, which approves and denies requests and sets and removes blocks.

**You need to manage Claude in Slack.** Claude Tag is Claude working as a teammate in Slack. A Claude Tag Bundle is a named set of access, such as connectors and repositories, that Claude can use in a Slack channel or workspace. In the Claude Tag API, `read:claude_tag` reads the Slack settings and Bundles. `write:claude_tag` sets up and removes channels, changes settings, attaches and detaches Bundles, and changes a Bundle's instructions, repositories, plugins, credentials and domains.

**You want one read scope for plugins, connectors and organization details.** The Compliance API scope `read:compliance_org_data` can call every Plugins API `GET` endpoint and every Connectors API `GET` endpoint (in beta). It also reads effective settings, security posture and organization metadata (names, types, roles and groups). It works only while the Compliance API is on.